**Q: Do jobs change at investment firms that adopt AI agents? Any new titles?**

Both happen at leading firms, according to Anthropic's guide "The AI investment firm." Under the practice it calls "redesign roles for human-agent work," these firms expand existing roles and add new ones. The guide's examples of new roles are skill authors, eval owners and agent operators. A skill is a set of instructions that Claude follows much like an employee would, and an eval is a scored test of an agent's work. The same firms also rethink how junior staff learn the job.